Still available, yet no longer the current Sonnet: that describes the model Anthropic released on February 17, 2026. Its place in the lineup has passed to Claude Sonnet 5.6, which Anthropic advises developers to consider adopting, and a migration guide covers the differences between the two. The older model is Claude Sonnet 4.6, marked legacy and selected on the Claude API with the ID `claude-sonnet-4-6`.